**Our Idira SWA tokens are minted for an internal gateway. If I leave the audience field empty on the Anthropic side, will the Claude API take them as they are?**

It won't. In Workload Identity Federation, a rule with no `audience` still checks the JWT-SVID (the short-lived JWT that Idira Secure Workload Access issues to your workload) for `https://api.anthropic.com`. Omitting the field leaves that check in place, so a token carrying only your gateway's audience doesn't match.

Adding the Anthropic audience to the gateway's token is a bad fix. When a JWT-SVID lists another service's audience too, that service could present the token to Anthropic. Request a JWT-SVID with the Anthropic audience alone. With spiffe-helper, that looks like this:

```text
jwt_svids = [{
    jwt_audience       = "https://api.anthropic.com"
    jwt_svid_file_name = "token"
}]
```